During a single debugging conversation, an infrastructure troubleshooting agent asks a smarter model for direction several times. The engineer assumed that the repeated opening part of that model's prompt was being reused between asks. It wasn't, because he had never turned that on.

The agent uses the advisor tool (beta) in the Claude API, in which an executor model consults a higher-intelligence advisor model. If the tool definition omits `caching`, the advisor's prompt is not cached. With `caching` set, each advisor call writes a cache entry at the chosen TTL (time to live), so later advisor calls in the conversation read the stable prefix.

```json
{
  "type": "advisor_20260301",
  "name": "advisor",
  "model": "claude-opus-5-5",
  "caching": {"type": "ephemeral", "ttl": "5m"}
}
```

The `ttl` accepts `"5m"`, the default, or `"1h"`.